**I exported `GITHUB_TOKEN` in my shell profile, so Claude Code should be able to auto-update our private marketplace now, right? It still isn't picking up changes.**

Exporting the token isn't enough. `GITHUB_TOKEN`, or any other provider token in the environment, doesn't by itself authenticate the check that Claude Code's background auto-update makes for new commits. That check goes through your configured git credential helpers, so a token takes effect only when a helper reads it. The `gh` CLI's helper is one that does: it reads `GH_TOKEN` and `GITHUB_TOKEN`. For GitHub, running `gh auth login` and then `gh auth setup-git` stores a credential that the background check can use without prompting.